`notification_endpoint_url` and `events` are the two required settings of a Zoom webhook subscription, according to the subscriptions reference in the Zoom plugin of Anthropic's knowledge-work-plugins repository. The first is your HTTPS endpoint, and it must be publicly accessible. The second is an array of the event types you want to subscribe to.

```json
{
  "notification_endpoint_url": "https://your-server.com/zoom/webhook",
  "events": [
    "meeting.started",
    "meeting.ended",
    "meeting.participant_joined",
    "recording.completed"
  ]
}
```